**Briefing: Ambiguous from the agent's side**

**Subject.** Ambiguous is a workspace for human-AI collaboration with a plugin listing in the Claude marketplace. The product claims below come from that listing.

**Getting in.** An agent can get started through CLI or MCP, and the listing puts the time at under a minute. CLI stands for command-line interface, and MCP stands for Model Context Protocol.

**Standing in the workspace.** Ambiguous uses the phrase "AI coworker." Each one holds its own identity. It uses the apps that the rest of the team uses and works on the team's same data.

**The apps.** There are 17 productivity apps, which the listing describes as "rebuilt from scratch" to make work flow across them. Docs, Mail, Chat, Sheets, CRM and Calendar are among them. CRM is short for customer relationship management.

**Tools for CRM, mail and collaboration.** Several listed tools line up by name with those apps. For CRM, the plugin lists `add_deal_line_item` and `add_pipeline_member`. For mail, it lists `add_forwarding_address` and `add_mail_thread_comment_reaction`. Two more tools concern membership: `add_shared_drive_member` names a shared drive, and `add_team_member` names a team. A final pair, `ack_mentions_activity` and `ack_thread_activity`, concerns activity from mentions and from threads. These eight tools are only part of the plugin's tool list.